**Conversation: should our agent team get a clock?**

**Ines:** Our Claude Opus 5.5 lead agent can start helper agents. Anthropic tested a sentence telling agents that time matters, together with an `[elapsed 252s]`-style clock. Did that cover teams?

**Ravi:** It did. The lead had a tool to start helpers of the same model, with no cap on their number. The sentence also goes at the end of every helper's brief, and the whole team reads one clock. In the measured runs, helper reports reached the lead in a separate message after the clock, outside the last tool result.

**Ines:** What were the gains?

**Ravi:** Smaller than a single agent's. On DRACO, the deep-research benchmark, the typical task took the team 17% less time at 20% lower cost, and the score was 1.6 points lower. On Humanity's Last Exam, typical time moved by 3% or less and the score didn't change clearly. The team was already quick on DRACO: without the additions it needed about half the single agent's time on the typical task and scored 3.3 points lower.

**Ines:** So helpers did a lot of the work?

**Ravi:** Hardly any. Without the sentence and clock, the lead started a helper in 5 of 300 DRACO attempts, 13 of 1,479 on Humanity's Last Exam, and none of 280 on the physics set. The numbers mostly describe the lead alone, with the team's instructions and tools.

**Ines:** Can I convert 17% into minutes?

**Ravi:** Not from these results. It's a median of per-task ratios, given that way because our tools will run at a different speed. An internal safety check that our requests don't have probably makes the DRACO time savings look slightly larger, too.